Fetching data from business tools one after another makes an owner wait long enough that they won't do it again, so all connector calls should go out together in one batch. A tool that fails or isn't connected gets noted and skipped. The stated design goal is "to say something useful on one connector and something excellent on six." These are instructions for Claude in growth-pulse, the growth-report skill of Anthropic's Small Business plugin, which keeps its metric-to-tool mapping in `reference/data_sources.md`.